**Claude limit resets after a downgrade or cancellation**

A limit reset is an offer, given occasionally to eligible Claude plans, that restores usage when redeemed. An unused one does not survive a downgrade or cancellation. If the user downgrades or cancels the Claude plan before using the reset, the reset is no longer available. This applies to five-hour resets, weekly resets, and Fable limit resets alike.